**`created_at`, `archived_at` and `display_name` on `anthropic_beta_tunnel`**

The `anthropic_beta_tunnel` data source, which represents an MCP tunnel in the Anthropic Terraform provider, includes three descriptive read-only String attributes. `created_at` is an RFC 3339 datetime string for when the tunnel was created. `archived_at` uses the same format for when it was archived, and is null if the tunnel is not archived. `display_name` is a human-readable name of 1-255 characters, null if unset.

```hcl
data "anthropic_beta_tunnel" "example" {
  tunnel_id = "tnl_..."
}

output "created" {
  value = data.anthropic_beta_tunnel.example.created_at
}
```